An engineer at an e-learning publisher applied the Terraform for a Google Cloud bucket, got pulled onto other work, and came back later. The check now says that the bucket comes from an earlier setup template.

In customer-owned storage for Enterprise Frontier Safeguards (in beta), either **Test setup** in the Claude Console or the Admin API's activate request can report this. Update the bucket with the current file:

1. Add any new Anthropic accounts wherever you listed Anthropic's accounts.
2. Click **Finish setup**, enter your project's ID, and download the file over the old one in your folder.
3. Run `terraform init`, then your apply command with the same values.
4. Wait 10 minutes, then click **Test setup** or activate again.

Read the plan in step 3 before confirming. If it fails, or would destroy or replace anything, answer `no` and contact your Anthropic account team.